A message containing newlines has to stay on one line in a JSONL file, where each line is a separate JSON object. Writing it with a raw `echo` would break that format, whereas Python's `json.dumps` escapes the newlines. For that reason, notifications in the StockPilot workshop are sent with a Bash append to the outbox like this one, whose example fields are "channel", "sku" and "message":

```bash
python -c 'import json; print(json.dumps({"channel": "ops", "sku": "SKU-0012", "message": "..."}))' \
  >> /mnt/user/sinks/outbox.jsonl
```

The method comes from the "How to send" part of the notify-templates skill.